**`client.beta` calls and automatic beta headers**

Calls on `client.beta.agents`, `environments`, `sessions`, `vaults`, `deployments` and `deployment_runs` leave the Anthropic SDK with `anthropic-beta: managed-agents-2026-04-01` already attached. Calls on `client.beta.memory_stores.*` get `agent-memory-2026-07-22` instead. SDK code for Claude Managed Agents (beta) therefore sets no beta header of its own. Memory store requests must not carry both headers, since that combination returns a 400.

```python
# Python
client.beta.agents.list         # SDK sends managed-agents-2026-04-01
client.beta.memory_stores.list  # SDK sends agent-memory-2026-07-22
```